The backend group at a commercial laundry service is split in two: one pair owns sign-in, and another owns the MCP server that reports machine loads and pickup times. The second pair has blocked out a week to learn Anthropic's token format before agents arrive.

They can skip that week. With workload authorization grants for Claude Managed Agents (in beta, available by request), Anthropic's JWT goes to the token endpoint of the authorization server. That server verifies the grant and returns its own bearer token, with the audience restricted to the `resource` value. The MCP server's job is to validate that access token as it would validate any other.

The MCP server does have to meet the general prerequisites: it implements MCP authorization, uses the streamable HTTP transport, and has a public `https` URL on the default port.